Two engineers at a language school argue about their planned student chat assistant. One wants to index the course catalog first, and the other wants to connect the class booking system. Neither has written down what a good conversation with a student looks like.

Anthropic's customer support agent guide for Claude starts with that missing piece. Before building, outline an ideal customer interaction that defines how and when the customer is expected to interact with Claude. The outline helps determine the technical requirements of the solution.

The guide's car insurance example lists alternating turns: what the customer does, then what Claude does. The school can copy that format. A turn where a student asks about evening Spanish courses shows that Claude needs course information in its context. A turn where the student books a trial lesson shows that Claude needs a tool that reaches the booking system.